*Odd behavior in Claude Managed Agents: I moved one agent between two environments without touching its tools. In one, web fetch reaches any site, and in the other it seems fenced in. Can the environment do that?*

It can, so compare the `networking` setting of the two environments. With `limited` networking, the `allowed_hosts` list applies to the `web_search` and `web_fetch` tools too, which would explain the fenced-in case. An environment with `unrestricted` networking does not limit those two tools, and a self-hosted environment doesn't either.

That covers only the environment level. The agent toolset has separate controls for these tools: `enabled: false`, `allowed_domains` and `blocked_domains`. Managed Agents is a beta, used with the `managed-agents-2026-04-01` beta header.